New evidence, a set of interview notes or a document production may arrive while an investigation is still open. Anthropic's Employment Counsel plugin, named employment-legal in the anthropics/claude-for-legal repository on GitHub, has a skill meant for those three occasions. It takes the newly arrived material into the open investigation's log, and its name is `investigation-add`.